# Design note: a dashboard column for temporarily raised limits

**Goal.** An internal dashboard for a Claude Enterprise organization should flag members whose spend limit was raised automatically and show what follows the raise. The data comes from List Effective Spend Limits (`GET /v1/organizations/spend_limits/effective`), a beta Claude API endpoint that does not support Claude Console organizations.

**Identifying the member.** Each row's `actor` is checked for `"type": "user_actor"`, since the other possible type, `scoped_api_key_actor`, represents a scoped Admin API key. A user actor supplies `user_id`, `name`, `email_address` and `deleted`. The dashboard keys on `user_id`, a tagged ID such as `user_01WxYzAbCdEfGhJkMnPqRsTu`, because the name and email are `null` for unavailable or deleted accounts. The boolean `deleted` is true only for deleted accounts, which separates those two cases.

**Flagging a raise.** A row is flagged when `auto_raise` is not `null`. Its three fields map to three cells:

| Field | Cell |
|---|---|
| `expires_at` | Expiry, a datetime such as `"2019-12-27T18:11:19.117Z"` |
| `reverts_to` | What happens afterward |
| `spend_limit_increase_request_id` | The request that was approved automatically |

The flag is not cleared when `expires_at` passes. A limit keeps its raised amount until Anthropic reverts it some time later, so a past timestamp is a normal state.

**Rendering the outcome.** The cell branches on `reverts_to.type`. A member who had a per-user limit before the raise produces this shape, in which the earlier limit is a string rather than a number:

```json
{"amount": "50000", "type": "amount"}
```

The cell displays that amount as the value to be restored. For type `inherited`, it states instead that the per-user limit will be removed and any inherited limit will apply again.